**Which skill in the Meta Ads Skills - Automations.app plugin helps me set up a split test?**

Use meta-ads-ab-test-design. It is one of the twelve AI agent skills in the plugin that Automations.app lists in the Claude marketplace, and its job is to design a Meta Ads experiment. The design it produces has three elements: a single variable, a meaningful conversion metric, and guardrails. In practice, the single variable means that the experiment changes one thing only, and the conversion metric is what the result is judged by. Guardrails are included in the design along with those two.